**Linked billing: funds that can and can't pay**

Linked billing, in beta as part of Claude Platform OAuth, charges an app's Claude API requests to a linked organization. How they get paid:

* **Credit bought in the Claude Console** for the billed organization can pay.
* **Invoiced billing:** the organization is invoiced for the requests.
* **Some promotional credits from Anthropic** can't pay, among them the monthly API credits included with Claude Max, Ultra, and Team plans.
* **Partner, VC, and startup program credits** from Anthropic aren't eligible.